`connector_tool` and `connector_scope` are two resource kinds in the `anthropic_rbac_role_permissions` data source of the public-beta Anthropic Terraform provider, and each has its own `action` values. A `connector_tool` grant carries a tool-access action, either `use` or `always_allow`. A `connector_scope` grant carries the scope action `grant`, which means the role may receive the named OAuth scope when tokens are minted for the connector.